**What Linked platforms displays, and for whom**

Linked platforms is a page in the customer's Claude Console, at https://platform.claude.com/keys/linked-platforms, used with Linked billing (Claude Platform OAuth, beta). Members of the customer's organization can open it if they have the Admin or Billing role. It reports two things about a linked app on different schedules. The app's spend this month, measured against the cap, shows within about a minute. The app's cost and usage this month update every few hours.